**Four misconceptions about prompt caching on the Claude API, corrected (TypeScript SDK)**

Prompt caching lets repeated requests to the Claude API reuse context that was already sent and pay less for it. Four beliefs about it lead to wrong code or wrong forecasts.

*"Automatic caching has to be nested inside the system prompt."* It does not. In automatic caching, `cache_control: { type: "ephemeral" }` is a field of the `client.messages.create` request itself, a sibling of `model`, `max_tokens`, `system` and `messages`:

```typescript
import Anthropic from "@anthropic-ai/sdk";

const client = new Anthropic();

const response = await client.messages.create({
  model: "claude-opus-5-6",
  max_tokens: 16000,
  cache_control: { type: "ephemeral" },
  system: styleGuideText,
  messages: [{ role: "user", content: "Which rules cover headlines?" }],
});
```

*"Turning it on makes every call cheaper."* The first request is charged in full. Only later requests that reuse the cached context are discounted, so a job that sends the style guide once gains nothing.

*"Repeat calls cost 90% less overall."* The reduction applies to the cached portion and to nothing else in the request. Roughly 90% is a rough guide for that portion. Each model has its own cache read price, so one percentage cannot describe all of them.

*"Token counting is an alternative way to get the discount."* Token counting, `client.messages.countTokens`, has a different job: it produces an estimate of input cost before a request goes out. Lowering the price of repeated context is the job of `cache_control` on `client.messages.create`. An application that wants both a forecast and a smaller bill uses both.